An airline's crew-scheduling assistant already reaches Claude on Amazon Bedrock (`bedrock-runtime`) through a shared wrapper around the Converse API. With 90 tools now in play, the team wants Claude to load only the ones each request needs.

The tool search tool does this by searching the tool catalog on demand, but the wrapper has to change. On Amazon Bedrock (`bedrock-runtime`), tool search is available through the InvokeModel API and not through the Converse API. These requests need to move to InvokeModel.

If the airline later changes providers, the feature runs on all of these platforms:

- Claude API
- Amazon Bedrock
- Claude Platform on AWS
- Claude Models on Google Cloud (Anthropic managed)
- Claude Models on Google Cloud (Google managed)
- Microsoft Foundry

The InvokeModel condition applies to `bedrock-runtime`. On each platform in the list, tool search is offered through the Messages API.